**Account tools and opportunity tools in the Backstory plugin: a comparison**

Backstory, a plugin in the Claude marketplace, lets users ask Claude about pipeline risk, stakeholder engagement, or next steps on their deals and accounts. Its listing names 18 tools. Five of the names refer to accounts and five refer to opportunities, and the two groups partly mirror each other.

Three pairs differ only in the word "account" or "opportunity":

| Named for accounts | Named for opportunities |
|---|---|
| `ask_sales_ai_about_account` | `ask_sales_ai_about_opportunity` |
| `get_account_status` | `get_opportunity_status` |
| `get_recent_account_activity` | `get_recent_opportunity_activity` |

The other names in each group have no direct match in the opposite group. On the account side, these are `account_company_news` and `find_account`. On the opportunity side, they are `get_opportunity_engaged_people` and `get_opportunity_scorecard`.

Read by name alone, both groups include a tool for asking "sales AI," a tool for status, and a tool for recent activity. Company news appears only among the account names. Engaged people and a scorecard appear among the opportunity names, with no version that has "account" in its identifier.

Together the two groups make up ten of Backstory's 18 listed tools, so more than half of the list is named for the accounts and opportunities that a user's questions about risk, engagement, and next steps concern.